**What happens on the server after an action is clicked**

Once a user of the email-agent demo (`claude-agent-sdk-demos` repository) presses an action button, the backend finds the matching action instance and uses its `templateId` to load the template containing the code. It builds an `ActionContext`, the object that gives handlers their full set of capabilities such as email operations, and invokes `handler(params, context)`. Afterward the run is recorded under `.logs/actions/`, the client receives the result, and a result message is injected into the chat session. The demo's Actions Specification (v2) assigns this whole workflow to `ActionsManager`.